**How do I know when my message batch is done in C#?**

*I awaited `Create` on the batches service and figured the work was finished at that point. Is there another step before I read results?*

Yes. Awaiting `Create` in the Anthropic C# SDK gives you a batch object, and with the Message Batches API you then wait until its `ProcessingStatus` is `"ended"`. Poll in a loop: pause, fetch the batch again by ID with `Retrieve`, and recheck the status.

```csharp
while (batch.ProcessingStatus != "ended")
{
    await Task.Delay(TimeSpan.FromSeconds(60));
    batch = await client.Messages.Batches.Retrieve(batch.ID);
}
```

In this code `client` is your `AnthropicClient` and `batch` is what `Create` returned. Note the reassignment of `batch`, which is how the loop condition sees the refreshed status. The 60-second pause is an example interval.